**Q: Am I right that Claude's business plans let me cap spending for the whole organization and also per person?**

Yes, both levels are supported. Granular spend controls, which Anthropic announced for Claude business plans on August 20, 2025, let admins set spending limits at the organization level and at the individual user level. Anthropic described their purpose as staying within budget while maintaining flexibility for essential projects. Granular spend caps are included in both the Team and Enterprise plans. Admins who enable extra usage for a user, which is charged at standard API rates, also control the maximum amount that user can spend on it.